A fitness-coaching app has an activity panel that shows what the agent is doing. The developer wants a line to appear whenever the agent consults or updates its long-term notes about an athlete, and goes looking for a special event type.

In Claude Managed Agents, reads and writes of a memory store (beta; text documents that persist across sessions) show up in the session's event stream as ordinary `agent.tool_use` and `agent.tool_result` events, for whichever tool touched the mount. The agent works on the store with the standard agent toolset, as it does with other files.

The panel's existing handling of those two event types already receives memory activity. To label it, the developer can watch for tool activity involving the store's directory, whose exact location is in `mount_path` on the session's memory-store resource.